A keyword rule at a toy manufacturer catches next season's product codenames when staff type them to Claude, but not when they arrive in a report added to the chat. The developer's loop reads only `text` blocks.

In a prompt frame from Inference hooks (Claude Enterprise organizations only), an attached file is its own content block in `messages`, and it can sit beside a `text` block in the same user message:

```json
{
  "role": "user",
  "content": [
    { "type": "text", "text": "Summarize the attached report." },
    {
      "type": "attachment",
      "file_name": "q2-report.txt",
      "media_type": "text/plain",
      "size_bytes": null,
      "text": "Q2 revenue grew 14% quarter over quarter..."
    }
  ]
}
```

The AI security server, the service that returns verdicts, should also read blocks whose `type` is `"attachment"`. Their `text` holds the file's text content when available, and `size_bytes` can be null, as shown.